Local experiments are a case where a new key is not the first choice. Say you run a small test program on your own computer, and it still authenticates to the Claude API with a legacy workspace key. The Claude Platform replacement here is CLI sign-in. A personal or service account key enters the picture only for other code, meaning code outside your own computer that is also not a workload with an identity provider.